A support chat that began on Claude Sonnet 5.6 and continues on Claude Opus 5.6 should not have its earlier messages trimmed at the handover: the Messages API request should still contain the whole conversation. The same holds for any other starting model. Applications that summarize long conversations have a second universal task, which is to allow space for lengthy summaries. That second task concerns the compaction feature.